**Sizing a Zoom video container for 720p or 1080p**

To get 1080p in a Zoom Web SDK, the recommended container is 1920 × 1080, and only in speaker view. For 720p the size depends on the layout: speaker view calls for 1280 × 720, while 720 × 411 is the minimum in gallery view. The recommendations appear as JavaScript objects named `fullHDContainer`, `speakerContainer` and `galleryContainer` in the HD Video Resolution guide of the partner-built Zoom plugin, in Anthropic's knowledge-work-plugins repository.

```javascript
const fullHDContainer = {
  width: 1920,
  height: 1080
};

const speakerContainer = {
  width: 1280,
  height: 720
};

const galleryContainer = {
  width: 720,
  height: 411
};
```